# Worked example: reviewing a pull request to anthropic-sdk-rust

Suppose a hypothetical pull request (PR) adds an optional feature, in hand-written code, to the Anthropic SDK for Rust. A reviewer applies REVIEW.md, the repository's review instructions, which name findings to report as "Important".

**Behavior.** The PR alters some shared logic, and the change takes effect even with the feature switched off, which is a finding. No test fails before the change and passes after it, a second finding. The same logic exists twice and only one copy was fixed, a third.

**Names.** A new public type spells an initialism in full capitals. In PascalCase and camelCase an initialism is written like a word, as in `AwsClient`, `UserId` or `ApiKey`, while a product name that isn't an initialism, such as `GitLab`, keeps its capitals. The reviewer first asks whether the name overrides or implements an existing one, or is the same option on another client. Neither exemption applies here, so it is reported.

**Async code.** A lock is held across an `.await`, and a returned stream is not `Send`; a future with that fault would be reported too. The code uses `tokio::time` where `crate::time` serves. Blocking work and `std::time::Instant` fall under the same rule wherever `crate::time` or the client's timer serve.

**Remaining items.** The reviewer also reports each of these:

- a doc block marked `ignore`
- a new `macro_rules!` in `src`
- a `From` that drops data without saying so (one that can fail counts as well)
- an error variant that the function cannot return
- code outside the feature that names what the feature brings
- a helper that a `match` already covers, as it would be if a standard trait or generated method covered it